**`omit` as a header value**

`omit`, imported with `from anthropic import omit`, is a value in the Anthropic Python SDK that removes a header from a request. In version 1 it matches the header name regardless of casing. The call below spells the name `X-Stainless-Timeout` and sends no `x-stainless-timeout` header. With `0.x` releases the same call still sent that header.

```python
from anthropic import Anthropic, omit

client = Anthropic()
client.messages.create(..., extra_headers={"X-Stainless-Timeout": omit})
```